**`/api/v2/downtime` (Datadog API)**

`/api/v2/downtime` is the current home of Datadog's scheduled downtime, a feature that suppresses monitor notifications. The endpoint reference in the datadog-api skill of Anthropic's claude-tag-plugins repository marks the older v1 `/api/v1/downtime` endpoints as deprecated and directs callers to v2. The same reference names a v2 downtime as the documented way to mute one monitor. To target a single monitor, the downtime's `monitor_identifier` field is set to that monitor's ID:

```json
{"monitor_id": <id>}
```